"It should only lose the last exchange," an engineer on an expense-report assistant argues, after the prompt cache stops paying off each time an employee types a new question. The assistant uses Claude Haiku 4.5 and had produced three thinking blocks, its reasoning ahead of each step, while fetching receipts with tools.

The loss reaches further back than the engineer assumes. Claude Haiku 4.5 strips earlier thinking when a user message that isn't a tool result arrives, and the cache miss starts at the first stripped block, not the latest. Here that is the reasoning before the very first receipt lookup, so the messages miss from there on. The cached tools and system prompt are kept.

Claude Sonnet 4.5, Claude Opus 4.1, Claude Opus 4 and Claude Sonnet 4 behave this way too, on platforms that still serve them. A model that keeps blocks, such as Claude Sonnet 4.6, allows cache hits across a conversation.